Two dated tools were added to Anthropic's Go client library in the second half of June 2026. For fetching web content, the 20260318 web fetch tool arrived on 2026-06-29 in Anthropic Go SDK 1.53.0. For running code, release 1.51.0 had already added a new tool on 2026-06-18, identified as `code_execution_20260120`.